**Where Cowork runs**

Cowork, the workspace in Claude that connects to tools through connectors and reads browser tabs through Claude in Chrome, lives in the Claude Desktop app. Remote sessions, which run on Anthropic's servers, put Cowork sessions on web and mobile too. Whether remote sessions are available depends on the plan, so check availability for yours before relying on web or mobile access.